**Q: I'm filling in the comparable companies table for the initiating-coverage skill in anthropics/financial-services. The covered company goes at the top with the peers under it, right? And which columns do I need?**

The order is the reverse. In the skill's report template, the peers come first (placeholders Peer A through Peer D) and the covered company takes the last row.

The columns are company, ticker, market cap in $B, EV/Revenue for two estimate years, EV/EBITDA for two estimate years, revenue growth and EBITDA margin. EV stands for enterprise value, and the template's estimate years are 2024E and 2025E. The header and final row read:

```
Company         Ticker   Market   EV/Rev   EV/Rev   EV/EBITDA  EV/EBITDA  Rev     EBITDA
                         Cap($B)  2024E    2025E    2024E      2025E      Growth  Margin
[Company]       COMP     XX.X     X.Xx     X.Xx     XX.X       XX.X       XX%     XX%
```